For a translation agency's admin page, a developer wants each change to the hosts that Claude can reach from Slack to link to the item that caused it. Using one ID field for every row produces broken links.

These rows are Claude Tag proxy rule events in the Activity Feed. A proxy rule is either a domain entry or the hosts and paths that get a Bundle credential, and the useful ID depends on which:

| Event | Field | Holds |
| --- | --- | --- |
| Any `ccr_agent_proxy_rule_` event for a domain entry | `rule_id` | The entry's `id` |
| `ccr_agent_proxy_rule_created` or `ccr_agent_proxy_rule_updated` for a credential | `injected_credential_id` | The credential's `id` |
| `ccr_agent_proxy_rule_deleted` for a credential deleted with the API | `cascade_trigger_credential_id` | The credential's `id` |

The last row covers only deletions made with the Claude Tag API, which is in beta for Claude Enterprise organizations only. Other rule events are matched through their `ccr_agent_proxy_rule_created` event, if recorded.